Zero data retention (ZDR) eligibility extends to mid-conversation system messages, the `role: "system"` entries that a developer appends to `messages` to change Claude's instructions during a conversation. Restrictions apply to Covered Models. The feature is a request-shape capability of the Messages API: these messages travel through the standard inference path, and nothing is stored server-side once the response has been returned.